More than 600 data sources, written as "600+", brought together into one source of truth: that is the claim made for CorralData on its page in the Claude marketplace. The examples given span electronic medical records (EMRs), customer relationship management tools (CRMs), ad platforms, point of sale (POS) and billing systems. The same page calls the product an AI analytics platform and states that it is HIPAA-compliant.